A kayak-tour operator already has a container that answers questions about tides and launch times, started separately from the demo that taught its developer how Claude reaches private tools. She wonders whether that container has to be rewritten into the demo's files.

It does not. In the quickstart stack for MCP tunnels on Claude Platform, a research preview that requires requesting access, an MCP server of your own can join in either of two ways: as a service in `docker-compose.yaml`, or by running on the same Docker network. In both cases the tunnel's proxy needs an entry for it under `routes` in `config/mcp-proxy.yaml`. The `tides` name, host and port here are her own:

```yaml
routes:
  echo: http://hello-mcp:9000
  tides: http://tide-mcp:9000
```

The last step is restarting the proxy with `docker compose restart mcp-proxy`.